An engineering manager named Tobias is deciding whether his team should build on a new infrastructure tool from Anthropic. Before he approves it, he wants to know how finished it is, which terms cover it, and where to report problems.

The tool is the Anthropic Terraform provider, and it is in public beta. Anthropic describes it as beta pre-release software. It is provided under the user's agreement with Anthropic, such as the Commercial Terms of Service, and under the Beta Services section of the Service Specific Terms.

Anthropic warns that, as development continues, "there may be breaking changes that require updates to your configuration." Tobias should plan for his team's Terraform files to need edits over time. Suggestions, bug reports, feature requests, and general thoughts go to Anthropic as GitHub issues on the anthropics/terraform-provider-anthropic repository.